# Decision guide: latest or pinned agent version for a Managed Agents session

Every session in Claude Managed Agents (beta) is an agent instance within an environment. You create the agent and the environment separately, and the session then references both and holds the conversation history over multiple interactions. Since agents are versioned resources, each create call settles which version the session runs. The shape of the `agent` argument decides it. Both Python examples below assume an SDK `client` and existing `agent` and `environment` objects.

**Choose the string form when new sessions should pick up the newest version.** An agent ID passed as a string resolves to the latest agent version.

```python
session = client.beta.sessions.create(
    agent=agent.id,
    environment_id=environment.id,
)
```

**Choose the object form when you need to control exactly which version runs.** Pinning also lets you stage the rollout of new versions independently.

```python
pinned_session = client.beta.sessions.create(
    agent={"type": "agent", "id": agent.id, "version": 1},
    environment_id=environment.id,
)
```

| Need | `agent` value |
| --- | --- |
| Start on the latest version | The ID as a string |
| Run one exact version | Object with `type`, `id` and `version` |
| Stage a rollout | Object with `type`, `id` and `version` |

An agent ID and an environment ID are required in either form.

**Check the model as well.** Sessions support these models:

- Fable: claude-fable-5-2, claude-fable-5-1, claude-fable-5
- Mythos: claude-mythos-5-2, claude-mythos-5-1, claude-mythos-5, claude-mythos-preview
- Opus: claude-opus-5-6, claude-opus-5-5, claude-opus-5, claude-opus-4-8, claude-opus-4-7, claude-opus-4-6, claude-opus-4-5-20251101
- Sonnet: claude-sonnet-5-6, claude-sonnet-5-5, claude-sonnet-5, claude-sonnet-4-6
- Haiku: claude-haiku-5-5, claude-haiku-4-5-20251001